**Recognizing an `sthr_` identifier on Amazon Bedrock**

An identifier that starts with `sthr_`, optionally continues with `local_`, and then has `01` followed by 22 more characters is shaped like a thread ID in Claude Managed Agents on Amazon Bedrock (beta). Those 22 characters exclude `0`, `I`, `O` and `l`. The exact regular expression is:

```
^sthr_(local_)?01[1-9A-HJ-NP-Za-km-z]{22}$
```

Two fields on the session thread object use it: `id`, which names the thread itself, and `parent_thread_id`, which names the thread that spawned it.